Someone looking for one course that runs from a first API request to agents can find it on Claude Academy. It opens with access to Claude through the API, then teaches how to evaluate prompts and how to engineer them. The middle modules cover tool use, retrieval augmented generation (RAG) with agentic search, and features of Claude. Later modules turn to the Model Context Protocol (MCP), the Anthropic apps Claude Code and computer use, and finally agents and workflows. This course is titled "Building with the Claude API".